**Letting other people install a Claude Code plugin by name**

When the author of a working Claude Code plugin wants other people to install it by name and get later updates, the plugin needs an entry in a catalog that says where to fetch it. That catalog is a JSON listing of plugins called a marketplace, and adding a plugin to one is what publishing means. The listing can go in Anthropic's directory, through a submission, or in a marketplace that the author runs.